A wholesale florist's ordering tool wants Claude's reply streamed, yet at the end it needs a typed object to write to its database. The developer's draft collects text fragments and runs a JSON parser over the joined string.

The `anthropic` Python SDK 1.x covers this with the `messages.stream()` helper, which accepts a Pydantic model as `output_format` for structured output. Here the model is `Order`:

```python
with client.messages.stream(..., output_format=Order) as stream:
    message = stream.get_final_message()
if message.stop_reason != "end_turn":
    raise RuntimeError(f"No structured output: {message.stop_reason}")
order = message.parsed_output
```

`get_final_message()` returns the completed message. The code then checks `stop_reason` and treats any value other than `"end_turn"` as having no structured output, raising an error that names the reason. Only after that check does it read `message.parsed_output`. This pattern also replaces 0.x calls to `messages.parse(..., stream=True)`, whose `stream` argument 1.x removed.